**Q: A colleague shared a Claude skill with me. I like the guy, but I don't know where he got it. What should I check before turning it on?**

Review it before enabling it. That advice applies to any skill from a less-trusted source, including one shared by a colleague. Start by reading the contents of the files bundled in the skill so you understand what it does, and pay particular attention to:

- code dependencies
- bundled resources such as images or scripts
- instructions or code that tell Claude to connect to potentially untrusted external network sources

The review matters because the most significant risks of skills are prompt injection and data exfiltration.